**Extra items to gather when programmatic access is skipped**

Leaving **Set up programmatic access** off while creating an MCP tunnel (research preview on Claude Platform) puts two more items on your list besides the tunnel ID and domain. One you produce: a CA certificate, generated by you and then registered on the tunnel. The other you reveal by clicking the eye icon beside **Token** on the Claude Console's detail page, and you should treat it as a secret. That value is the tunnel token.